**Finding which agent version a run involved**

At a small publishing house, Ngozi manages an agent that her editors keep revising. After starting a deployment by hand, she messages the team to ask which revision of the agent it involved, and nobody is sure.

The answer is in the response from the Claude API's beta Run Deployment Now endpoint, `POST /v1/deployments/{deployment_id}/run`. The endpoint returns a deployment run, a record of a single execution. In Anthropic's example of that record, the `agent` field is an object with three members:

```json
"agent": {
  "id": "agent_011CZkYqphY8vELVzwCUpqiQ",
  "type": "agent",
  "version": 1
}
```

Here `id` identifies the agent, `type` is the string `"agent"`, and `version` is a number rather than a string. Ngozi can log `agent.id` and `agent.version` with each run instead of asking around.